Technical measures from Anthropic may be made available to tailor product experiences for certain end users, including minors. A child-safety system prompt is the example Anthropic gives of what it may provide. These measures are helpful but not infallible. An organization that lets minors interact directly with a product incorporating Anthropic's API(s) should use them in conjunction with its own safety features.